List Models, the `models/list` method of the Claude Models API, gives code a way to look up what each available Claude model can do and how many tokens it handles. For every available model, the response includes these fields:

```
max_input_tokens
max_tokens
capabilities
```

The first two carry token limits, and `capabilities` is an object that reports feature support. The API reference lists the endpoint's parameters and its full response.